**Code review: a per-member plugin request that returns 400**

The change under review calls the Claude API's beta Get Plugin Usage endpoint to list Claude Code and Cowork plugin activity per member:

```http
GET /v1/organizations/analytics/plugins?date=2026-03-10&group_by[]=user_id&filter[]=product:claude_code&filter[]=product:cowork&order_by=plugin_name&order=asc
```

**Blocking: the sort parameters.** `plugin_name` is the default for `order_by`. Sending it explicitly returns 400 whenever the request also has `group_by[]` or a filter on `product`, `rbac_group_id` or `user_id`, and this request has both. Deleting `order_by` alone does not help, because `order` without `order_by` is rejected under the same conditions. Remove the two together:

```http
GET /v1/organizations/analytics/plugins?date=2026-03-10&group_by[]=user_id&filter[]=product:claude_code&filter[]=product:cowork
```

**Context on sorting.** The other accepted `order_by` values are `distinct_user_count`, `install_count` and `invocation_count`, and anything unsupported is a 400. `order` is `asc` or `desc`. Its default is `asc` for the endpoint's sort column and `desc` when `order_by` names a metric, which yields a top-N ranking.

**Approved: the filters.** Entries follow the `dimension:value` form. Two entries on the same dimension combine as OR, so this request matches either product, while an entry on a different dimension would combine as AND. The supported dimensions are `plugin_name`, `product`, `rbac_group_id` and `user_id`, up to 100 entries.

**Approved, with a note: the grouping.** `group_by[]` accepts `product`, `rbac_group_id` and `user_id`, also capped at 100 entries. `plugin_name` can be filtered on but is not a grouping dimension, and an unsupported dimension in either parameter returns 400. Each grouped row includes its `user_id` as an extra field. Grouped results paginate like ungrouped ones, so the caller has to follow `next_page`.